A company with a Python worker and a TypeScript backend, both calling Claude Opus 4.6 on Amazon Bedrock (`bedrock-runtime`), has to keep both Anthropic SDKs off the newest major version. The newest one defaults to API version `2026-10-21`, and Claude models numbered 4.6 or lower can reject that on Bedrock with a 400 error. These commands install the last major version from before the change, first for TypeScript and then for Python:

```bash
npm install @anthropic-ai/bedrock-sdk@0
```

```bash
pip install -U "anthropic[bedrock]<2"
```